When a professor corrects a law student's draft inline and approves it, the student can still learn from the change, because the original is preserved in the log and the diff is visible. The professor's edited version is the one that counts as approved. Two other outcomes are possible: a plain approval, which marks the status approved and notifies the student, or a return with a note, which asks the student to revise and resubmit. These three actions (approve, edit-then-approve, return) make up the professor's options in the `supervisor-review-queue` skill of Anthropic's Claude for Law School Clinics plugin.